Success for a scheduled run on a self-hosted Claude Managed Agents server means that the run's session started. The run is counted as successful at that moment, even if a model call fails afterward. The result therefore says nothing about whether the task was completed. To verify that the agent finished what the scheduled deployment asked for, read the session history.